During beta header cleanup, `/claude-api migrate` (the `claude-api` Agent Skill's subcommand for moving to a newer Claude model) removes beta headers that the target model doesn't require and switches Messages API calls from the beta method back to the standard one. `client.beta.messages.create()` becomes `client.messages.create()`, and four SDK languages have their own spelling:

```text
Go:   client.Beta.Messages.New()        → client.Messages.New()
Java: client.beta().messages().create() → client.messages().create()
C#:   client.Beta.Messages.Create()     → client.Messages.Create()
PHP:  $client->beta->messages->create() → $client->messages->create()
```